**Q: I assumed the SNOMED CT Terminology connector on the Claude marketplace was something Anthropic put together. Is that right?**

No. SNOMED International builds and maintains the SNOMED CT Terminology connector for Claude. That organization owns SNOMED CT, the clinical terminology that the connector exposes, so the connector comes from the same body that owns the terminology itself. The terminology server that the connector uses to give Claude access to SNOMED CT also belongs to SNOMED International.